The Model Context Protocol (MCP), an open standard, has official software development kits (SDKs) that cover both sides of an MCP connection. With one of these SDKs, a developer can write an MCP server, the program that exposes tools, resources and prompts. The same SDK can also be used to write an MCP client, the application that connects to such servers. Each SDK's page holds the installation instructions, documentation and examples for its language.